Readable code, a place to run, and tests that show whether the work is right are three things an agent needs, and software teams already have them, whereas most enterprise teams begin without them. Anthropic thinks this difference is part of the reason, though not presented as the whole of it, that software engineering takes such a large share of agent use. The suggestion is made in "Don't let infrastructure slow down your agent build."